A warehouse team tunes a Claude-based picking assistant against a scored test set, and its lead wants to know when the scoring scripts get touched. The `/claude-api hillclimb` workflow, which improves an app round by round against an eval, tracks this through `harness_paths` in `_state.json`. The field holds repo-relative paths to the runner script, the grader and any other file the eval command executes:

```json
"harness_paths": ["evals/run_picking.py", "evals/grade_picking.py"]
```

If either file has changed since the user last ran the runner with `--approve-harness`, the runner refuses to start. After reviewing an intended edit, the lead runs it with `--approve-harness` again.

The lead should not mistake this gate for a lock. It only detects changes in the files it digests. The boundary itself is the session allowlist for the runner command.